Throughput and latency counted alongside accuracy when SK Telecom judged whether its Claude deployment performed well enough. "Performance wasn't just about model accuracy—the throughput and latency had to meet our standards," said SK Telecom's Eric Davis in Anthropic's case study. By his account, the company put a lot of effort into reaching that level of performance on Amazon Bedrock.